Lena, a client service associate, keeps a birthday spreadsheet so that her advisor doesn't miss a client reaching an age that changes their options. She asks which ages the firm's meeting prep already watches. The `/pre-meeting` skill in Anthropic's Claude for Financial Advisors plugin tells Claude to check a household's key dates against these milestone triggers:

- 50, for catch-up contributions
- 59½, for penalty-free withdrawals
- 62-70, for Social Security
- 65, for Medicare
- the RMD (required minimum distribution) age, taken from the CRM where it gives one and otherwise set by birth year

A household member who is at one of these ages, or approaching it, appears as an opportunity under Planning Opportunities in the prep doc. A client about to turn 65 would therefore be listed for the Medicare milestone.